How will a coding agent know that a finished app actually works from start to finish? Arjun, who coordinates a community library, faces this question while planning a lending app. `BUILD_PLAN_TEMPLATE.md` in the archived repository anthropics/riv2025-long-horizon-coding-agent-demo handles it in `final_integration_test`, which asks for 8-12 end-to-end user scenarios that exercise the full application.

Each scenario has three parts: a description of the workflow, the step-by-step actions, and the expected outcome at each step. According to the template, these scenarios become the demo agent's acceptance criteria and guide its test writing. One of Arjun's scenarios might follow a member borrowing a book, listing every action in order and stating what should happen after each. He would need at least seven more to reach the range the template asks for.